**`created_by` on a memory version**

`created_by` says who made the change recorded by a memory version in a Claude API memory store (beta). It is `null` if the author wasn't recorded, and otherwise one of four types:

- `session_actor` with `session_id` (`sesn_...`): an agent acting during a session.
- `api_actor` with `api_key_id` (`apikey_...`): a direct API caller; the ID identifies the key, not the secret.
- `user_actor` with `user_id` (`user_...`): a human, for example in the Anthropic Console.
- `service_account_actor` with `service_account_id` (`svac_...`): a workload, for example via Workload Identity Federation.

```json
{ "created_by": { "session_id": "sesn_011CZkZAtmR3yMPDzynEDxu7", "type": "session_actor" } }
```